**Q: No human has typed anything in my tool loop for six rounds, so a `clear_at: "next_user_message"` note from round one is still active, correct?**

It isn't. In the Claude Messages API, tool results travel in `role: "user"` messages, and a user message made up entirely of `tool_result` blocks counts as the next user message. Your round-one note was cleared when the following batch of tool results was appended: it is still in `messages`, but the model no longer receives its text.

Every new round of results stops earlier turn-scoped reminders from rendering. To keep one in view through a client-side loop, append a fresh copy after each `tool_result` message; Claude Sonnet 5.5 might ignore reminders sent that frequently, so space them out there. The feature is in beta (header `mid-conversation-system-clear-at-2026-08-21`).